Three precautions apply when prompting Claude Fable 5.1 to work unattended through the Claude API. Leave unchanged the opening that says "The user is not watching in real time and cannot answer questions mid-task," since it produces much of the result. If the product requires certain confirmations, name them in a new sentence placed after that opening. Test on your own workload whether the model asks less often about ambiguous requests, a possible side effect. All three concern the autonomy block, the system prompt text starting "You are operating autonomously."